More consistent answers across teams and jurisdictions, room for new mandates and earlier fund launches are three outcomes claimed in an Anthropic case study. Consistency comes from everyone drawing on the same knowledge through the DomusAI internal assistant. New mandates are possible because more documents no longer directly mean more manual review. Funds go live sooner through faster processing, in cases where document review is on the onboarding path. The company is Alter Domus, a fund administrator using Claude.